**RAG mode for project knowledge in classic Claude projects**

Retrieval Augmented Generation (RAG) mode lets a classic Claude project handle large amounts of content in its knowledge base. When the project's knowledge approaches context limits, Claude enables RAG mode automatically, expanding capacity by up to 10x while maintaining response quality. The feature is limited to paid Claude plans: Pro, Max, Ultra, Team, or Enterprise. Free accounts do not get it.